**Delivering `Authorization` or `Host` headers through Claude Code settings**

Headers such as `Host` and `Authorization` fall among the credential, org or tenant, routing, and API-behavior headers that Claude Code treats specially, depending on where the value originates. Delivered through server-managed settings, a value setting one of them is a setting that needs approval. Supplied by project or local settings, it is governed by the rules for when values in a settings file's `env` block apply. The variable in question is `ANTHROPIC_CUSTOM_HEADERS`, which attaches custom headers to requests.